**`/autocompact` and cloud sessions that Claude starts**

`/autocompact` changes the auto-compact window in Claude Code on the web. Version 2.1.361, released January 6, 2027, changed most new cloud sessions that Claude starts to use the same auto-compact window as the user's session. On auto, that window became 400K, where it had been 1M. The change covered most of these sessions rather than all of them.